**Q: The MCP resource examples I copied contain only `method` and `params` with a `uri` or `cursor`. So request metadata is optional for resource calls, right?**

No. In the 2026-07-28 version of the Model Context Protocol (MCP) specification, every request MUST include the required `_meta` request metadata fields, and `resources/list` and `resources/read` are no exception. The specification's resource examples leave `_meta` out only for brevity.

The `_meta` request metadata consists of these fields:

- `io.modelcontextprotocol/protocolVersion`
- `io.modelcontextprotocol/clientInfo`
- `io.modelcontextprotocol/clientCapabilities`

A client built by copying the short examples literally would therefore send incomplete requests. Treat those examples as showing the resource-specific parts of a message, and add the required `_meta` fields to each request that your client sends.